**I'm writing types for the Claude Tag Bundle credential response. Is `allowed_hosts` a single string, and can I count on `last_used_at` having a date?**

Neither assumption matches Anthropic's example response for Get Bundle Credential, the endpoint in the Claude API's beta Claude Tag organization API that fetches one credential (a secret held for an outside service) of a Bundle. These are the relevant fields from that example:

```json
{
  "allowed_hosts": ["api.example.com"],
  "created_at": "2026-12-09T18:00:00Z",
  "last_used_at": null,
  "path_prefixes": ["/api/v1/"],
  "read_only": false,
  "updated_at": "2026-12-09T18:00:00Z"
}
```

Both `allowed_hosts` and `path_prefixes` are arrays of strings, even though each holds one entry here. `read_only` is a boolean. `last_used_at` is `null` in the example, so your type has to accept null. `created_at` and `updated_at` are timestamps.